**Q: Python SDK, Claude API. How do I turn on the memory tool and tool result clearing at once? Two calls?**

One call is enough, since both features go in the same request. List the memory tool (files where Claude can keep notes) under `tools`, and put the tool result clearing strategy, part of the context editing beta, under `context_management`:

```python
import anthropic

client = anthropic.Anthropic()

response = client.beta.messages.create(
    model="claude-opus-5-6",
    max_tokens=4096,
    messages=[{"role": "user", "content": "Review the project files."}],
    tools=[{"type": "memory_20250818", "name": "memory"}],
    betas=["context-management-2025-06-27"],
    context_management={"edits": [{"type": "clear_tool_uses_20250919"}]},
)
```

The tool has type `memory_20250818` and name `memory`. The edit that clears old tool results is `clear_tool_uses_20250919`. The call goes through `client.beta.messages.create`, with `context-management-2025-06-27` in `betas`.